`StructuredOutput`, the tool a Claude Agent SDK agent calls to deliver its answer when `outputFormat` (TypeScript) or `output_format` (Python) is set, can be called more than once for a single query. When the object passed to it doesn't match the JSON Schema, the `tool_result` block carries `is_error: true` in place of the text `Structured output provided successfully`, and the agent calls the tool again. If validation never succeeds within the retry limit, the result is an error rather than structured data.